**Q: From the Compliance API project list, how can I tell who can see a project and whether someone deleted it?**

Two fields in the `GET /v1/compliance/apps/projects` (List projects) response cover this. The boolean `is_private` describes visibility: false means the project is visible to all organization members, and true means it is accessible only to the creator and specified collaborators. A private project is therefore not necessarily limited to one person.

The `deleted_at` field holds the timestamp when an end user deleted the project, and it is null otherwise. One exception applies to both fields. When `is_coordinated` is true, meaning the project's conversations are remote sessions instead of chats, `is_private` is always true and `deleted_at` is always null.